**What follows once you know who qualifies for ZDR**

Knowing which customers meet Anthropic's criteria for zero data retention (ZDR) leaves two jobs for a company on Claude Platform. Traffic from eligible customers has to be kept apart from the rest. Those eligible customers also get marked, and that can only happen after each of them has its own record to mark. The record is a user profile, and the eligibility check as a whole applies to certain models.